**Faster operations and deeper change: two levels in Anthropic's life sciences vision**

Anthropic's Enterprise AI Transformation Guide for Life Sciences separates the operational gains it envisions from a change it considers larger. The two levels can be set side by side for regulatory and clinical work. Both columns describe Anthropic's vision rather than documented outcomes.

| Area | Operational gain envisioned | Deeper change argued |
|---|---|---|
| Regulatory teams | Submissions are prepared in weeks instead of quarters | Teams are freed to build stronger submissions |
| Safety signals | Clinical operations resolve them in near real time, along with protocol questions | Organizations catch them earlier |

The shorter submission cycle is tied to AI assistants that understand the rules involved. The guide lists CFR (the Code of Federal Regulations), ICH (International Council for Harmonisation) guidelines and global requirements.

Other parts of the deeper change reach past these two areas. Anthropic argues that AI-first life sciences organizations bring therapies to patients faster and draw out insight buried in decades of clinical and real-world data. It also says they free every scientist to focus on discovery.

On discovery, the guide refers readers to Claude for Life Sciences. By Anthropic's account, Eli Lilly, AbbVie and Sanofi are among the organizations that trust it to accelerate scientific discovery.